**Decision guide: questions for a team considering Railway**

*Does the team want to run its own infrastructure?* Railway describes itself as the all-in-one intelligent cloud provider for developers. Under its model, the team brings code or picks a template, and Railway handles building, deploying, networking and scaling on infrastructure that Railway operates itself. The stated aim is to leave the developer free to focus on building.

*Does the team need somewhere to run agents, builds or untrusted code?* Railway offers sandboxes for those three uses. A sandbox is an isolated, short-lived Linux VM (virtual machine), and Railway says one can be created in seconds.

*How will the team handle growing traffic?* Logs, metrics and deploy history are gathered in one place on Railway. When traffic grows, the team can add replicas (more copies of a service) or raise CPU and memory.

*Who bills the team's Claude Platform organization?* If Anthropic bills it directly, the team can link the organization in Railway through linked billing, a feature that is in beta. Anthropic then bills the team for the Claude usage in Railway.

*Does the team hold an Anthropic commitment?* With linked billing, an existing commitment can be used for that Claude usage. Pay as you go is the other option.

*Is the team counting on credits or on a single bill?* Some credits can't be used with linked billing, and any subscription that Railway charges is billed separately.